**Getting plainer, less dense text from Claude Fable 5.1**

When Claude Fable 5.1's sentences run long and paragraphs are heavy, describe the style to avoid. Tell the model that figurative phrasing like "this point earns its keep" should give way to the literal "this point still matters," because metaphors make readers work harder and bring in unintended connotations. A user message is the better place for this guidance, though the system prompt is also an option. The anti-pattern being defined is called mannered prose, and the one-line request "Please remove all mannered prose." is often effective too.